One of a topologist's parallel attempts was cut off midway, leaving pages of promising but unfinished reasoning. She asks whether that work is wasted or, worse, trusted. Under the math-proof plugin's siege skill it is neither. A query with status "partial" has a file `DIR/round{r-1}_q{k}.partial.md` (DIR is the run directory, r the current round, k the query number), holding the notes of an engine that was cut off part-way.

The plan brief tells the judge, the sub-agent planning the round, to read that file for leads and for material to build new queries on. Nothing in it counts as established. In the claims ledger, which marks claims PROVED, REFUTED or OPEN, it can prompt an OPEN line or a new query, but never by itself a PROVED line. The one exception is a partial file holding a complete written proof or refutation of the goal.